**Resumable Messages beta: platforms and terms at a glance**

Resumable Messages, refusal and fallback handling included, is in beta under the header `resumption-2026-10-08` on:

- Claude API
- Amazon Bedrock (not AWS GovCloud)
- Amazon Bedrock bedrock-runtime (InvokeModel only, not Converse; not AWS GovCloud)
- Claude Platform on AWS
- Claude Models on Google Cloud, Anthropic managed and Google managed
- Microsoft Foundry

It is provided under the customer's agreement with Anthropic, such as the Commercial Terms of Service, and the Beta Services section of the Service Specific Terms.